**Q: Once my deployment agent finishes the write phase, I rebuild the request without the write tool. No tool definition means no tool calls, right? This is on Claude Sonnet 5.6.**

That assumption doesn't hold on Claude Sonnet 5.6. Leaving a tool out of the request partway through a conversation has two problems. It counts as an edit to earlier turns, which is a kind of change that can return an error on this model. And in the cases where the request goes through without an error, Claude Sonnet 5.6 might keep calling the tool you left out.

To retire the write tool mid-conversation, remove it with a `tool_removal` block instead of omitting its definition. The `tool_removal` block is in beta.